Limiting the **Effort** control to low, medium, and high for Claude Sonnet 5 and Claude Opus 5 is done per model in Claude Desktop on third-party (3P). An entry in the `inferenceModels` list can be a model ID string or an object, and the cap needs the object form. Write each capped model as, for example, `{ "name": "claude-opus-5", "maxEffort": "high" }`, and give `claude-sonnet-5` the same treatment. The field that holds the cap is `maxEffort`.